**Highlighting the right blocks from a Claude citation**

An interface that highlights cited passages in a custom content document has to know where the range stops. If the Claude API reports a range from 0 to 1, only the document's first text block should light up; the second stays unmarked. The reason is that the starting position is 0-indexed while the ending position is left out of the range. In the `content_block_location` citation object, those two positions are named `start_block_index` (inclusive, from 0) and `end_block_index` (exclusive).